**Q: I'm juggling a big migration that needs lots of Claude Code cloud sessions. Can something manage them for me? I already connected GitHub with `/web-setup`.**

Use a project. When one body of work calls for many Claude Code cloud sessions, a project has Claude start them and keep track of them for you.

Your GitHub setup needs one more step, though. Threads in a project require the Claude GitHub App to be installed on each repository they clone, and this holds whichever method you used to connect GitHub. Having run `/web-setup`, which sends your local `gh` CLI token to your Claude account, doesn't remove that requirement. Install the Claude GitHub App on every repository that the project's threads will clone.